Suppose a script authenticated with an API key tries to remove a member from a Claude Console organization:

```
DELETE https://api.anthropic.com/v1/organizations/users/{user_id}
```

Removing a member changes who has access, so the Admin API treats it as a sensitive action, which API keys can't perform unless an admin has turned on an exception. The request fails with status 403. Resending it with an access token that has the `org:admin` scope is the remedy. A caller can recognize this failure by reading `error.details.error_code`, which holds `api_key_sensitive_actions_disabled`.